**`cleanupPeriodDays` does not accept `0`**

`cleanupPeriodDays` is the Claude Code setting for the number of days that session transcripts and other application data are kept before deletion. Its minimum is `1`, so a value of `0` fails validation and cannot be used to express long retention. To keep transcripts for a long time, give the key a large number of days:

```json
{
  "cleanupPeriodDays": 3650
}
```